`bucket_label_value` is a string field of `BetaGoogleManagedDataControls`, the beta Claude API object that holds a user profile's encryption key and storage bucket settings for Claude on Google Cloud's Agent Platform. It gives the label value that every bucket set up for that profile must have. The value is fixed for the profile and never changes.